**`prompt_text` on Claude Code's user prompt event**

`prompt_text` is an attribute of the `claude_code.user_prompt` OpenTelemetry event in Claude Code v2.1.287 or later. It holds the same value as `prompt` and is redacted under the same gate, so it contains the prompt content only when `OTEL_LOG_USER_PROMPTS=1` is set. It is the attribute to read on a backend that stores dotted attribute names as nested objects. Such a backend reads `prompt.id` as `id` inside an object named `prompt` and can lose the prompt string.

```bash
export OTEL_LOG_USER_PROMPTS=1
```